# Code review: a script that deletes an RBAC Group's Claude Code managed settings

The submitted bash script calls the Claude Code Managed Settings API, which is in beta and open only to Claude Enterprise organizations:

```bash
curl https://api.anthropic.com/v1/organizations/claude_code/managed_settings/rbac_groups/012rppKaSVsmTo6NqRDXQXNF \
    -X DELETE \
    -H 'anthropic-version: 2026-10-21' \
    -H "Authorization: Bearer $ANTHROPIC_API_KEY"
```

**Blocking: no beta header.** The script sends the optional header, `anthropic-version`, and omits the required one. All requests to this endpoint need `anthropic-beta: ce-claude-code-managed-settings-2026-10-06`, so this call returns `404` as written. Once the header is added, a `404` can still mean that the organization is not enabled for the beta.

**Blocking: truncated ID.** The last path segment is the `rbac_group_id` parameter, a string holding the RBAC Group's ID. That ID has the prefix `rbac_group_`, which the script dropped. Pass the whole value, such as `rbac_group_012rppKaSVsmTo6NqRDXQXNF`, through a variable.

**Question: which key is in `$ANTHROPIC_API_KEY`?** The credential this endpoint accepts is an Admin API key at the organization level with the scope `write:claude_code_managed_settings`. Please confirm both the key type and the scope.

The corrected call looks like this:

```bash
curl https://api.anthropic.com/v1/organizations/claude_code/managed_settings/rbac_groups/$RBAC_GROUP_ID \
    -X DELETE \
    -H 'anthropic-version: 2026-10-21' \
    -H 'anthropic-beta: ce-claude-code-managed-settings-2026-10-06' \
    -H "Authorization: Bearer $ANTHROPIC_API_KEY"
```